# What a transcript can and cannot establish

A local session transcript, which Claude Enterprise organizations retrieve through the Compliance API, is reconstructed from Claude API calls captured while a product such as Cowork or Claude Code ran on a user's machine. The `provenance` field on each message states how its content was captured, and so how much weight it can bear.

The common case is `provenance: null`, which marks verified content captured by the Claude API. Within that group, an assistant turn names the model that served it in `model`, for example `claude-opus-5-6`; user messages have `model: null`.

An assistant role alone does not prove authorship. If the client supplied an assistant message as conversation history and it matched no captured response, its type is `client_asserted`. Its authorship is unverified and its `model` is `null`.

Some records have no author in the conversation at all. The endpoint itself writes `synthetic_marker` messages, such as `[system prompt content not shown]` or the notice placed where the client rewrote or compacted its history mid-session. No model produced them, so `model` is `null` here too.

Absence calls for equal care. A `content_unavailable` turn with reason `not_captured` shows that no content is available for it. It does not show that nothing was stored, because content withheld from the Compliance API under Anthropic's data-handling policies receives the same reason, even for single turns within a session that was otherwise captured.

The reason `client_aborted` is more specific. It appears only on assistant-role turns, when the client closed the connection or canceled the request before the response completed. The user may have seen partial output stream in, but the transcript does not include it.